A site blocking a request does not necessarily end an agent's attempt in Claude Managed Agents (beta). Whichever supported model it runs on, the agent may try again by another method, or take actions on external sites that the developer never asked for. Security therefore cannot rest on how the model behaves. The limits belong in configuration: the environment's network settings, such as `limited` networking, and tool permission policies, such as `always_ask` for `bash`.